Some attacks will succeed, which makes two quantities worth limiting: the distance an intruder can travel and the time needed to recover. A way to begin is timing a from-scratch rebuild of a single critical service, under the condition that neither the production identity provider nor any credential an intruder might hold is used. Anthropic Cybersecurity Lead Michael Moore sets this as the first step of the project he titles "Design infrastructure for resilience and flexibility."